A sales operations lead with no law degree asks whether she will be locked out of features once she says so during setup. In the commercial-legal plugin (GitHub repository anthropics/claude-for-legal), the cold-start-interview skill has Claude tell non-lawyer users, once and not on every output, that they can use every feature: research, review, drafting and tracking. Two things change. First, outputs are framed as research for attorney review rather than verdicts, so instead of "GREEN — sign it" she gets findings and the questions to ask before signing. Second, the plugin pauses before steps with legal consequences, namely signing a contract, sending redlines to a counterparty, or accepting or declining a renewal. At those points it asks whether she has reviewed with an attorney and puts together a short brief so that conversation is fast.